`--timeout=330s` sets how long `kubectl wait` watches for gateway pods to be deleted when you stop a departing Helm install of a Claude Enterprise MCP tunnel. The deployment is scaled to zero first, and the uninstall runs once the wait succeeds.

```bash
kubectl -n mcp-tunnel scale deployment/mcp-tunnel --replicas=0
kubectl -n mcp-tunnel wait --for=delete pod --timeout=330s \
  -l app.kubernetes.io/instance=mcp-tunnel,app.kubernetes.io/component=gateway &&
  helm uninstall mcp-tunnel -n mcp-tunnel
```

After a timeout, check `kubectl -n mcp-tunnel get pods` for a stuck pod before you run the commands again.